# Incident review: every Claude API call failed after a Go SDK v2 deploy

**Summary.** A batch worker moved from v1 to v2 of the Anthropic Go SDK, the release that uses Claude API version `2026-10-21`. It started cleanly, and then all of its requests failed.

**Cause.** The worker built its client with two credential options:

```go
client := anthropic.NewClient(
	option.WithAPIKey(apiKey),
	option.WithProfile("work"),
)
```

Under v1 this sent the API key and logged a warning. In v2, passing any two of `option.WithAPIKey`, `option.WithAuthToken`, `option.WithConfig`, `option.WithProfile` and `option.WithFederationTokenProvider` to `anthropic.NewClient` is an error. `NewClient` has no error return value, so the problem surfaces on each request instead of at startup.

**First fix, incomplete.** We dropped the profile option and requests still failed. A helper was also passing the result of `anthropic.DefaultClientOptions()` into `NewClient`. The hosts export `ANTHROPIC_API_KEY`, and the credential that this function finds in the environment counts as one we passed, which made two again. `NewClient` applies those defaults by itself, so the helper was removed.

**Final state.**

```go
client := anthropic.NewClient(option.WithAPIKey(apiKey))
```

**Follow-ups.**

- Audit services that pass only a config, profile or federation token provider option. In v1, `ANTHROPIC_API_KEY` and `ANTHROPIC_AUTH_TOKEN` took priority over those three. In v2 the single option is used as given, and no credential comes from the environment or a profile on disk, so those services may now authenticate with a different credential.
- Replace `option.WithConfigQuiet` with `option.WithConfig`. It existed to silence the v1 warning, which v2 no longer logs, so it is deprecated and behaves the same as `option.WithConfig`.